**Our habit is to stamp a work-product header on everything legal drafts. I assume the corporate-legal `/written-consent` skill puts it on the consent too?**

It does not. The `/written-consent` skill in Anthropic's claude-for-legal repository treats the executed written consent as a corporate record that is not privileged, so Claude is told to leave the work-product header off the consent as circulated. The drafting notes, signatory tracker and analysis are work product, and those do carry the header. Its text comes from the `## Outputs` heading in `~/.claude/plugins/config/claude-for-legal/corporate-legal/CLAUDE.md`, and it differs by user role, which is recorded under `## Who's using this` in that same file.